**Where does my Setup hook's output go in a headless Claude Code run? I echo messages from the script and see none of them with `-p`.**

In non-interactive mode with `-p`, a `Setup` hook's stdout, stderr, and exit code show up in the run's output only as `hook_response` events, and only when you launch with `--output-format stream-json --verbose`:

```bash
claude -p --init --output-format stream-json --verbose "your prompt"
```

Search the stream for `hook_response` events to find what the script printed and how it exited. Without that combination of flags, the hook's output isn't part of the run's output. Returning a JSON `systemMessage` is no workaround, because Claude Code discards a `Setup` hook's JSON output fields.